**After a plan change, the tile goes quiet**

Between contracts, Kwame, a freelance video editor, moved to a different Claude plan. The next time he opened the Claude app, the daily digest on his iPhone read "This widget isn't available for this account."

The message means his new plan doesn't include widgets. Home Screen widgets made with Claude for iOS are in beta on the Pro, Max, and Ultra plans, and after a change to a plan without them, a widget shows that text the next time the app is opened.

His digest was fed by a scheduled task, and what happens to it depends on the new plan. If the plan has no scheduled tasks, the widget's task is saved but won't run. If the plan does have scheduled tasks, Kwame should delete the task under Scheduled.